A developer at a design agency builds a report that groups sessions by label. Her client retries failed calls after a fixed short pause, and it keeps hitting this 503:

```text
The tags of one or more sessions can't be read right now. Try again after the number of seconds in the `Retry-After` header.
```

The Claude Compliance API's local session endpoints, for sessions that run on users' machines, return this `overloaded_error` when the API cannot read a session's tags. A fixed pause ignores the wait that the response specifies. The client should use exponential backoff (from 1 second, doubling up to 60 seconds) and treat the `retry-after` value as a floor: whenever the computed delay is shorter than the header's number of seconds, wait for the header's value. Each retry sends the same `page` cursor as the request that failed.